**Q: Since web fetch has no usage fee, I figured there's nothing to guard against. A teammate says I should still set some kind of cap. Why?**

Your teammate is right, because fetched content is billed as tokens. The Claude API web fetch tool adds no charge of its own, but whatever it brings into the conversation context costs standard token rates. A link that looks harmless might lead to a 500 kB research paper PDF, which is about 125,000 tokens, compared with about 2,500 for an average webpage.

The cap is the tool's `max_content_tokens` parameter. It limits how much fetched content gets consumed, which protects you from accidentally pulling in something huge. Choose the value from your use case and budget: short articles need far less room than long reports.